A custom cabinetry shop's design assistant, built on Claude Fable 5.1, condenses long chats in the shop's own code. After one such pass, "no handles on the upper doors" had become "minimal hardware," and a width of 87.5 cm had become "about 90."

Paraphrase is the wrong treatment for those details. The summarization instruction recommended for client-side compaction, meaning summaries requested by the developer's own code, has six items, and two of them call for exactness:

```text
(3) anything that was asked for, decided, agreed, ruled out, or established as a preference, constraint, or boundary — stated exactly;
(6) specific details that would be hard to reconstruct — names, numbers, dates, exact wording, links or references — kept exactly.
```

Item 3 covers the handle decision and item 6 covers the measurement. Claude Fable 5.1 responds well to being told what to retain, so the shop should adopt the full six-item instruction.